**We're on Claude Enterprise and a lot of our work is simple and repetitive. Which of the lighter models fits, Sonnet or Haiku?**

It depends on how simple. Claude Sonnet has Moderate token intensity and suits everyday tasks, writing, analysis, and Q&A. It's a fast option for lighter everyday work, and it can serve as the default for groups doing high-volume, simpler work. Claude Haiku has Low token intensity and is best for simple lookups, summaries, and fast responses, which makes it the pick for high-volume, lightweight automation tasks. A workflow like summarizing support tickets is worth evaluating on Haiku, since it can significantly reduce consumption.